An invoice-processing pipeline makes Claude fill in a record for every scanned bill by requiring it to call one particular tool each time. It ran cleanly on Claude Sonnet 5. After the model ID was changed to `claude-sonnet-5-5`, each of those requests came back with a 400 error.

The cause is forced tool use, which means a request obliges the model to call a tool through the `tool_choice` parameter. On Claude Sonnet 5.5, `tool_choice` types `any` and `tool` both return a 400 error. It is one of five ways in which code written for Claude Sonnet 5 can break on Claude Sonnet 5.5.

Swapping `tool` for `any` won't help, since both types are rejected. The developer needs to search the pipeline for every `tool_choice` of type `any` or `tool` and remove it from requests that go to Claude Sonnet 5.5.